`otlp_endpoint` cannot carry credentials in Claude for M365, the Claude add-ins for Excel, PowerPoint, Word, and Outlook. If the OpenTelemetry collector address contains a user name or password, the add-in refuses it. A collector that needs credentials gets them through the separate `otlp_headers` setting, which holds authentication headers as `key1=value1,key2=value2` pairs, for example:

```text
Authorization=Bearer <token>
```